**Stage 1 and stage 3 of attack-surface-analysis compared**

The attack-surface-analysis skill in the Claude Security plugin for Claude Code runs as a pipeline, and two of its stages look at configuration from different positions.

| | Stage 1 | Stage 3 (Configuration Interaction Audit) |
|---|---|---|
| Question | What does the default configuration reach? | How do non-default option combinations interact? |
| Link to the other stage | It is the origin of opt-in gates that the user may apply. | A later run validates the option that such a gate adds, as a dependency. |

The stages compose. After the user has applied an opt-in gate from stage 1, the program has a new option, and checking that dependency falls to a later run of stage 3.

Stage 3 works from a list of eight interaction patterns: fallback downgrade, master-switch shadowing, normalization override, precedence override, mode crossover, split enforcement, limit bypass and feature collision. The last of these shows what an interaction looks like. In a feature collision, an operator enables two features independently, and the way one initializes or chooses resources leaves the other unusable or unverified even though its code can still be reached.

The boundaries of stage 3 are stated. Compile-time configuration is outside it, since the audit deals with the config file and the CLI. Its coverage extends to combinations that the code connects. An interaction carried only by data values and shared state, without a shared predicate, initialization or enforcement point (a location where a check executes), is detected only if its influence arrives at an enforcement point. The audit directs Claude to state this remainder in the results.